# Rollout checklist: adding a second image feed to a coordinate pipeline

Use this list when a pipeline that pre-resizes images for the Claude Messages API starts taking input from somewhere new. An unfamiliar feed, like a change of model resolution tier, can deliver sizes that the server shrinks without notice, and the returned pixel coordinates then stop matching your files.

1. **Sort the images by whether their dimensions matter.** A screenshot that will be clicked needs exact dimensions. A logo can shrink harmlessly.

2. **Mark only the first kind.** The optional `transformations` field is set block by block, and each block is judged by its own value alone, so both kinds can share a request:

```json
[
  {
    "type": "image",
    "source": { "type": "base64", "media_type": "image/png", "data": "..." },
    "transformations": { "oversized_image": "error" }
  },
  {
    "type": "image",
    "source": { "type": "base64", "media_type": "image/png", "data": "..." },
    "transformations": { "oversized_image": "downsize" }
  }
]
```

   The first block fails the request if it would be resized. The second keeps automatic resizing, and leaving the field out has the same effect, because `"downsize"` is the default.

3. **Test samples without inference.** Send embedded images from the new feed to the Token counting endpoint, which applies `transformations` and rejects them as Messages would. It won't fetch URL or file ID images and rejects them, so those are first checked by the Messages API.

4. **Expect the other preprocessing to continue.** Format conversion, orientation correction and padding still run on marked images. Padding removes no content.

5. **Keep handling the hard limits.** The 8,000 px cap on the longest side and the tighter per-image limit for many-image requests produce their own rejections, and neither value of `oversized_image` gets an image past them.